Rating a customer conversation and summarizing it are separate jobs handled by separate Claude instances in one e-commerce support platform's design. The instances cooperate behind the scenes, and together they form what the company's CTO, Marcin Gwizdała, called a network of specialized AI processes. This system of agents was built by Tidio, as reported in Anthropic's customer story.